**Symbolic links in `allowedWorkspaceFolders`**

A symbolic link listed in `allowedWorkspaceFolders` isn't always honored on an SSH remote host. Claude Desktop leaves out some links, for example one located inside another listed folder, and it refuses to start a session in a folder that only such a link allows. Check where a link leads before listing it. If the target is an ordinary working folder, list that folder instead of the link. This advice excludes a target that is an SSH user's home, contains a home, or is a hidden folder in a home or a folder inside one.